After a three-hour refactoring session in Claude Code, a graduate student wants to reread the instruction he gave near the start. He drags through pages of tool output, and his mouse wheel moves so slowly that the search takes minutes.

Claude Code 2.1.139 (May 11, 2026) added two aids. The transcript view gained navigation keys: `{` and `}` jump between user prompts, `?` brings up the keyboard shortcuts, and `v` toggles the shortcut panel. Jumping from prompt to prompt with `{` and `}` skips the output in between and gets him to his own messages. For the wheel, the same release added the `/scroll-speed` command, which tunes mouse wheel scroll speed and shows a live preview, so he can try a speed before settling on it.